Suppose a repository has `.env` files, a `secrets` directory and `config/credentials.json`, and Claude Code should neither read them nor run `curl`. Four `Read` rules and one `Bash` rule express that, and they belong in the `permissions.deny` array of `settings.json`:

```json
{"permissions": {"deny": ["Read(./.env)", "Read(./.env.*)", "Read(./secrets/**)", "Read(./config/credentials.json)", "Bash(curl *)"]}}
```

These rules have gaps: a script that opens the files itself can still reach them unless the sandbox blocks it, and `sh -c 'curl …'` doesn't match the `curl` rule.